# Troubleshooting: `no setting in the server response could be applied as written`

**Applies to:** Claude Code clients receiving server-managed settings, the organization policy delivered from Anthropic's servers on Claude for Teams and Claude for Enterprise plans.

**Symptom.** The startup notice, `/status` and `claude doctor` report a failed load with this cause, and the entry states which policy the session is running on. Clients that enforce fail-closed startup with `forceRemoteSettingsRefresh` exit at startup instead.

**Cause.** Claude Code applied nothing from the payload and left its cache unchanged. That happens only when three conditions hold together:

1. Every setting in the payload fails validation.
2. No failed setting falls back to a stricter value.
3. The payload contains a key other than the retention keys `cleanupPeriodDays` and `desktopSessionCleanupPeriodDays`.

**How a partly invalid payload differs.** On v2.1.169 or later, when only part of a payload fails schema validation, Claude Code surfaces a validation error and applies all the remaining valid settings. The security approval dialog, which asks users to accept certain delivered settings, evaluates what was salvaged. A stripped entry is never shown for approval and never executes.

**What later launches do.** A startup running on the cache at `~/.claude/remote-settings.json` repeats the decisions of the fetch that wrote it. Entries that failed stay dropped, and keys that fail closed keep their stricter values. An invalid value for either retention key remains in the cached copy but is never applied.

**Diagnosis.** Write a debug log and search it for `Remote settings`:

```bash
claude --debug-file <path>
```

**Prevention.** Run `claude doctor` on a test machine to validate a payload change before the organization receives it.